While reviewing a proposed column mapping, a business analyst at a Medicaid managed care organization (MCO) asks whether each member's line of business has to be looked up record by record. Under the LOAD-CLAIMS.md guide of the fraud-detection skill in Anthropic's anthropics/healthcare repository, it does not. The `program` column of the `enrollment` table, the table that stores one row per contiguous coverage span, is constant per payer feed and equals the payer's line of business. A Medicaid MCO loads `medicaid`, and an MA (Medicare Advantage) plan loads `medicare`. Every span from this analyst's own enrollment feed therefore carries `medicaid`. A different `program` value appears on rows that record other coverage, which are ingested from the payer's COB/TPL file with the other payer's `program`.